Claude Tag sessions run in cloud environments, but they don't receive Claude Code server-managed settings. As a result, an `availableModels` allowlist (the list of models users may select) that an administrator delivers from the admin console doesn't reach them. In a self-hosted environment, where sessions run on the organization's own compute, Claude Tag sessions still read the managed settings file in the runner image. Setting the model for these sessions is covered under "Choose the model for a scope" in the Claude Tag admin guide.